Fatima demos a chatty MCP server to her team through the MCP Inspector. She never asked for logs, yet every connection fills the panel with detailed messages, and she would like this one server to start quiet.

On modern connections, those using the 2026-07-28 revision of the Model Context Protocol, a client opts into logs on each request by stamping `_meta["io.modelcontextprotocol/logLevel"]`. The Inspector's per-server default is `debug`, the most verbose level, because the Inspector is a debugging tool. Fatima's requests were therefore opted in from the start.

To opt back out by default, she sets `modernLogLevel: "off"` on that server:

```json
"modernLogLevel": "off"
```

The setting is per server, so her other servers keep the `debug` default. When she does want output, the **Log Level per Request** control on the Logs tab is where she picks a level.